**Why Claude asks before searching or using a connector**

A member of a Claude for Government organization is asked to confirm before every web search and before Claude adds a further folder to a Cowork session. Connector actions get the same treatment, apart from certain read-only tools, including those of the Microsoft 365 connector, once Claude Desktop is at version 20.3155.0 or newer. These requests are the product's default approval prompts.